The `limit` query parameter has a separate allowed range on each list endpoint of the Claude Platform Compliance API. A value above the endpoint's maximum fails validation and returns a 400 `invalid_request_error`, for example:

```text
limit: Input should be less than or equal to 1000
```

The number in the message is the maximum for the endpoint that was called, so 1000 here is not a ceiling to assume for all endpoints. Lower `limit` to fit that endpoint's range and resend.